**Browser toolset agents act on what they read**

The browser toolset (beta, Python and TypeScript SDKs) lets supported models such as `claude-opus-5-6` pick the next action based on the pages they read. A page, or text injected into it, can therefore attempt to reach internal services, pull files off the host, or trigger actions with real effects. Before using anything but a throwaway browser, write a URL policy, intercept requests, set container egress policy, confine uploads and downloads, gate consequential members with `confirm`, and isolate the browser host per session. Anthropic's Security considerations precautions apply too.